**`--ignore-scripts` in Claude Code's plugin dependency install**

`--ignore-scripts` keeps `preinstall`, `install`, and `postinstall` scripts from running when Claude Code automatically installs a plugin's Node.js dependencies. It is one of the limits that ensure no code from the plugin or its packages executes during the install. As a result, dependencies that build native modules in those scripts download but don't compile. For an npm-source plugin, Claude Code fetches the package before this install, and none of the package's own install scripts run during the fetch.